An automation contractor is moving an invoice entry bot from a single computer use tool to the entry that declares the whole family. His old code set a display number and a zoom flag, and he cannot find where those go.

They do not carry over. In the Claude beta Messages API, the computer toolset (`BetaComputerToolset20260801`) carries only `type`, `configs` and `cache_control`. The single-tool options `display_number` and `enable_zoom` are not fields of a toolset entry, so he should delete them.

Every member of the toolset is enabled by default, zoom included, so he needs no setting to have zoom available. Zoom is controlled through `configs.zoom.enabled`. To turn it off, he adds this to the toolset entry:

```json
"configs": {"zoom": {"enabled": false}}
```

A member disabled via `configs` is removed from the schema served to the model.